**Changing or hiding assistant text as Claude Code displays it**

Some Claude Code setups call for altering the assistant's message text as it appears, or for keeping it from being shown. Release 2.1.152 gave hooks that ability by adding a new event, through which a hook can transform or hide assistant message text as it is displayed. The event is called `MessageDisplay`.